Two columns in Oksana's warehouse table, one for artifact names and one for blurbs, have no values for recent rows. She suspects that her ingestion job is dropping fields from the Claude Compliance API feed and has spent the morning adding debug logs.

Her job is working. On the `claude_artifact_published` activity returned by GET `/v1/compliance/activities`, neither `description` nor `title` is populated any longer. The gallery-card description supplied at publish time is intentionally omitted from the feed, and `title` is deprecated.

Oksana can stop expecting `description` from this feed and fill the name column with a second lookup. When `claude_published_artifact_id` starts with `cart_` (a Code Artifact), the title comes from List Code Artifacts. For other artifacts, she looks up `claude_artifact_version_id` with Get artifact metadata. Neither lookup works once the artifact is deleted.